While exporting the website rules that Claude follows at a news publisher, a developer notices that one rule carries a short expression that the others lack. The developer wonders how to create a similar rule from a script. The export came from the Claude Tag API (beta, Claude Enterprise organizations only), and the field is `match.condition` on a domain entry, a Bundle's allow or block rule.

This string is an extra condition on the request, written in Common Expression Language (CEL). An entry with no condition returns `null`. SDKs show that absence in their own way: `None` in Python and Rust, `nil` in Ruby, `Optional.empty()` in Java and `""` in Go.

The API can't set `match.condition`. The script can read and display it, and any narrowing that it sends has to use `hosts`, `ports`, `methods` and `path_patterns`.